**Looking for a year-long credential for throwaway build machines**

Every job in Aiko's CI system runs on a fresh machine that is destroyed afterward. She wants one credential she can paste into the pipeline's secrets so each job can start Claude Code cloud sessions, and a one-year token from `claude setup-token` looks like the answer.

It doesn't fit. Claude Code has no long-lived CI token for dispatching cloud sessions from ephemeral runners today. Control over cloud sessions comes from the scope `user:sessions:claude_code`, which is capped server-side at 30 days. The token that `claude setup-token` mints lasts a year but is inference-only, so it doesn't cover that scope.

To test her self-hosted environment (public beta on Team and Enterprise plans), Aiko should run `claude -p` from a long-lived CI host signed in with `claude auth login`, and repeat that login interactively before its 30-day grant ends.